A custom Skill, meaning an Agent Skill that you upload to Claude Platform yourself, belongs to the whole workspace that receives it. It is not tied to an end user, a conversation or a session. Reading it, using it and deleting it are all open to any API key with access to that workspace. When certain Skills have to remain apart from others, upload them to a dedicated workspace and reach them only through keys scoped to that workspace.